The errors in a recipe-development assistant went away last week, but output token usage has climbed since. The harness rewrites an earlier message on each turn, and to stop the Messages API from rejecting Claude Fable 5.2 requests, the team set `thinking.block_binding.prefix_mismatch_behavior` to `"drop_block"` (beta, with the `thinking-binding-controls-2026-08-01` header).

That setting throws away thinking blocks made invalid by an edit to the history. Anthropic tested dropping earlier thinking on every turn and saw Claude Fable 5.2 think again, producing more output tokens. Every-turn dropping is the worst case, and it matches what this assistant does. A harness that edits old turns only occasionally faces a different increase, because the size depends on how frequent the edits are.

The team should measure output tokens on its own tasks before relying on `"drop_block"`. Keeping the history append-only, apart from compaction and context editing, means no thinking is dropped.